Twenty-three operations tagged App, one tagged Apps and three tagged Manifest add up to 27 endpoint operations, where a tag is the label under which endpoints are grouped. Those 27 operations use 19 distinct path templates. The figures describe the Zoom Marketplace API and come from the coverage table and tag index in `marketplace-apps.md`, a reference in the Zoom plugin for Claude within Anthropic's knowledge-work-plugins GitHub repository.